An innovation program coordinator learns, by chance at lunch, that two engineers have been working separately on nearly the same idea. She would like such overlaps to surface on purpose.

Jamf was exploring an answer in Claude Cowork when software engineer Nick Benyo spoke with Anthropic. He called shared read/write between users "the most exciting piece" of Cowork's potential and noted that most of Jamf's work so far had been read-heavy. The skill under exploration, a guided workflow, gives engineers a template to workshop ideas and walk through feasibility. It then writes the output to a persistence layer, where it is stored, and uses similarity search to connect the engineer with others working on something related. Benyo said those connections happened by accident at the time, and that Jamf saw the real leverage in building discovery into the workflow itself.